Email from self-hosted Claude Managed Agents travels over an SMTP connection that uses STARTTLS, and the server has no other connection method. If the server fails to start after an email change, check whether the SMTP port was set to `465`, a value that prevents startup. The setting to look at is `mail.port`, also named `CMA_MAIL__PORT` as an environment variable.